**Occasional failed calls through an MCP tunnel in Claude Enterprise**

*Now and then a tool call through our tunnel dies midway, at no consistent hour. I thought connections only dropped during maintenance windows. Is something broken?*

Not necessarily. The tunnel client's connections close routinely, and this can happen at any time of day. Whatever call is in progress at that moment can fail. The member or Claude then has to send the failed call again.

Longer calls are more at risk of being interrupted. For that reason, build long-running tools on your MCP server so that calling them more than once is safe. A tool that creates a record, for example, should avoid producing a duplicate when the same call is sent a second time.